`CLAUDE_CODE_EXPERIMENTAL_AGENT_TEAMS`, the variable that controls Claude Code's experimental agent teams, follows settings precedence. Setting it to `0` in the user `settings.json` overrides a shell export. Project settings, local settings, and a `--settings` payload apply after user settings, so an `env` entry setting the variable to `1` in any of them wins. Managed settings apply after every other source; if an organization enables agent teams there, an administrator has to change the managed value.